The onboarding script at a language-learning startup checks each new laptop's Claude API access by running `ant --api-key "$KEY" models list`. On a freshly installed machine it stops with `flag provided but not defined`.

That laptop has version 2.0.0 of Anthropic's `ant` CLI, the release for API version `2026-10-21`, which removed `--api-key` and `--auth-token`. A value typed on the command line is visible in shell history and process listings. Both flags had printed a deprecation warning since v1.27.0.

| Removed flag | Replacement |
| --- | --- |
| `--api-key <key>` | `ANTHROPIC_API_KEY`, `--api-key-stdin`, or `ant auth login` |
| `--auth-token <token>` | `ANTHROPIC_AUTH_TOKEN` or `--auth-token-stdin` |

The smallest edit to the script moves the key into the environment:

```bash
export ANTHROPIC_API_KEY="$KEY"
ant models list
```